Clicking through screens by hand is how a solo developer planned to confirm that her wedding-speech drafting app survived the move from the `anthropic` Python SDK 0.x to 1.x. The app calls the Claude API from many modules, and some code paths run only rarely, so manual testing could miss an old call.

Two static checks do the job better. First, compile everything in the upgraded scope, here the `src/` directory; this command must pass:

```
python -m compileall -q src/
```

Second, if the project has a type checker configured, such as `pyright` or `mypy`, she runs it with 1.x installed. Nearly every call site missed during the upgrade is a type error on 1.x, so the checker's output points to the leftovers. "Nearly every" is not all, so she also runs the test suite if it works without credentials.